**Decision guide: where to start with an MCP tunnel in Claude Enterprise**

*Do you already have a tunnel in claude.ai?* If so, find out whether it dates from the research preview. Any one of three signs on the tunnel's page is enough: it carries a **Beta** badge, it shows **Beta token**, or it lacks a **Connect tokens** section. For such a tunnel, the first thing to read is the guidance on upgrading from research preview. An install that only needs a later release follows "Upgrade to a new release".

*Where will the tunnel stack run?* A team with a Kubernetes cluster deploys with Helm. A team with a Linux host deploys with Docker Compose. Those are the two setup routes.

*What stays the same on both routes?* You verify the release before you deploy it, and the verification step does not differ between Helm and Docker Compose. A team that runs both kinds of deployment has one procedure to learn.

*What changes with the route?* The way you look up your release afterward. On Docker Compose, the image digests in the deployment directory's `.env` file tell you which release you have. On an install made with `helm`, the chart version tells you.

*What will setup create?* If the setup component in release 3.0.0 creates a certificate authority (CA) for the tunnel, that CA uses ECDSA P-384. Setup runs from `tunnel-gateway`, the proxy image, so there is no additional setup image to choose.